**Q: My job calls the Claude API through `ant` and ends up in the wrong workspace. Any way to see what the CLI actually picked?**

Run `ant auth status`. It prints the credential source the CLI selected (API key environment variable, OAuth sign-in, federation, Google Cloud, or profile), the active profile, the workspace the active token is scoped to, and the configuration directory paths.

```text
Active profile:  default
Config dir:      ~/.config/anthropic
Profile config:  ~/.config/anthropic/configs/default.json
Credentials:     ~/.config/anthropic/credentials/default.json

Credentials
  (active) * Profile (user_oauth) [via active_config]       sk-ant-oat01-EXA...
...

Workspace
  (active) * Workspace                                      wrkspc_01... (Engineering)
```

The rows marked `(active)` are the winners. In this output, the OAuth sign-in stored under the `default` profile supplies the credential, and the workspace is Engineering.